Someone maintaining a crossword-clue generator bookmarked a feature list for Vertex AI and has been ticking items off against it. The company's account, though, is on Claude Models on Google Cloud (Anthropic managed), so the list describes the wrong product.

Anthropic operates this platform. Availability statements about Vertex AI, or about plain "Google Cloud", refer to Google's Vertex AI, which the docs call "Claude Models on Google Cloud (Google managed)".

The correct baseline is the first-party Claude API: what works there works on the Anthropic-managed platform, apart from a listed set of features with their own status. That set includes fast mode, computer use, MCP tunnels, self-hosted sandboxes, server-side `fallbacks`, `inference_geo` and user profiles. Prompt caching and token counting are outside it, so the generator can use both as it would on the Claude API.